Anthropic's prompt caching measurements came from code with three cache breakpoints: the newest user turn carried one, the user turn before it carried another, and the third sat on the system block. The positions were picked by the Claude API skill that comes with Claude Code, which can add caching to an existing integration from the prompt `/claude-api add prompt caching to this integration`. Breakpoints positioned in the request this way are called explicit cache breakpoints.